**Another team runs its own Agent Sandbox workloads on our GKE cluster. The self-hosted Claude Managed Agents `v1beta1` migration only touches the `cma` namespace, so I can ignore them, correct?**

Not correct. Step 4 of the move, which stores every object as `v1beta1`, is a loop that covers the whole cluster. It lists sandboxes, sandbox claims, templates, and warm pools in all namespaces with `kubectl get "$type" -A` and patches each one, including that team's.

If other applications use Agent Sandbox, their objects have to be migrated before you run that loop. The Agent Sandbox project describes how in its API migration guide: https://agent-sandbox.sigs.k8s.io/docs/getting_started/api-migration-guide/